# Briefing: Claude Code controls for people who manage settings

This briefing covers four configuration changes from Claude Code 2.1.217 and 2.1.219 that matter to anyone who maintains settings for the tool.

**Sandbox network access.** Release 2.1.219 introduced `sandbox.network.strictAllowlist`. With this setting, a sandboxed command that tries to reach a host missing from the allowlist is denied, and no prompt appears.

**Managed MCP lists.** MCP servers are external servers that Claude Code connects to, and managed allowlists and denylists govern them. In 2.1.219, `${VAR}` entries in those lists changed where they get their values. They resolve from the startup environment and from managed-settings env, where earlier they used settings-file env. Diagnosis improved in the same release: `claude mcp list` and `/mcp` show the HTTP status and error text for a server that fails to connect, and MCP config values with hidden leading or trailing whitespace produce a warning.

**Dynamic workflow size.** The `workflowSizeGuideline` key, new in 2.1.219, lets any settings file set the Dynamic workflow size guideline. The guideline is advisory. While a settings file supplies it, users do not see the matching row in `/config`. That row is otherwise where they pick another size or unrestricted. The default from 2.1.219 was medium, which aims for fewer than 15 agents.

**Concurrent subagents.** A separate limit arrived in 2.1.217, which capped concurrently running subagents at 20 by default so that a single message cannot launch unbounded background agents. To use a different number, set the `CLAUDE_CODE_MAX_CONCURRENT_SUBAGENTS` environment variable.